**`rm -f /etc/claude-desktop-ssh.new/settings.json`**

This command deletes the settings file from `/etc/claude-desktop-ssh.new`, the replacement folder that an administrator builds when repairing a host for Claude Desktop SSH remote sessions:

```bash
rm -f /etc/claude-desktop-ssh.new/settings.json
```

It is an optional step for administrators who want no time limit on the host. Run it as root, after creating the new folder and before swapping that folder in for `/etc/claude-desktop-ssh`. An administrator who wants a limit skips it and keeps the file, which holds the `unattendedLimitMinutes` number.